**Design note: the usage credit request flow on seat-based Enterprise plans**

**The division of roles.** Usage credits keep members on Standard and Premium seats working in Claude, Claude Cowork and Claude Code when their included usage runs out. Both Claude Team and seat-based Enterprise plans have them, and enabling or purchasing them is reserved for Owners and Primary Owners. On seat-based Enterprise plans, a built-in request flow gives members a way to ask for more.

**The member's side.** A "Request usage credits" link appears when a member of a seat-based Enterprise organization hits the included usage limit. One click sends the organization's Admins a request for one of two things: a switch to a Premium seat, which applies to someone now on a Standard seat, or usage credits enabled for that user account. The link then reads "Request sent to admin".

**The reviewer's side.** Admins as well as Owners can handle these requests. In Organization settings > Usage, "Review requests" opens a modal with three details per entry: who asked, which seat they hold, and when they asked for more usage. Approval is made per request, with the "Increase limit" button beside it. A daily email listing all of the organization's outstanding requests also goes to Admins and above.

**Closing the channel.** An organization that does not want members submitting these requests can remove the option. An organization owner finds the Usage credit requests setting and toggles it off, which prevents users from sending them.